**I'm forking the Claude for commerce shopping agent. Shouldn't every rule, including cart behavior, go into a skill?**

Only some of them. The shopping agent in the Claude for commerce blueprint divides its instructions by how often they are needed.

Five skills load on demand:

- search and discovery
- purchase research
- planning toward a goal
- customer care
- memory and personalization

Rules that matter on most turns stay in the system prompt. Cart and checkout semantics belong in that group, along with presentation and grounding. Grounding here means that the agent states products, prices, availability, and store terms only from tool results in the conversation. To match the reference design, leave cart behavior in the system prompt, and look to the skills for flows such as customer care.